**The life of an `srt-proxy` process, in order**

`srt-proxy` is the standalone HTTP proxy in Anthropic's Sandbox Runtime. The embedding host starts it and also runs the decider, the separate process that allows or withholds each forwarded request.

**At launch.** The proxy inherits descriptors from the host. One is `--lifeline-fd <fd>`, the read end of a pipe in the host's hands. Another is `--ca-fd <fd>`, from which the proxy reads a PEM private key and certificate up to EOF; these form the CA used to terminate TLS. A proxy started without `--ca-fd` refuses every CONNECT.

**Before the first request.** The listener stays unserved until the decider sends its hello message.

**While serving.** Requests go to the decider for a ruling. One case ends in a refusal from the proxy itself. When a `GET`, `HEAD` or `OPTIONS` request has a body, meaning chunked content of any kind or a `Content-Length` other than zero, a `need_body` from the decider produces `403` with deny code `bodyless_method_body`. The upstream server receives nothing. These three methods are assessed without their body, and the proxy declines to show the decider an empty body while forwarding the actual one.

**Throughout.** The `--debug` flag sends logs to stderr. For hosts with no way to read another process's memory use, the environment variable `SRT_PROXY_REPORT_RSS_MS` adds a periodic report: given a positive integer N, the proxy emits `srt-proxy rss <bytes>`, its resident set size, on stderr each N milliseconds.

**At exit.** The process stops when the lifeline pipe ends, when the decider's stream ends or breaks the protocol, or when the listener fails.